**Q: Which settings control who sees an identity provider at Claude sign-in?**

Two settings do, both under **Single sign-on** on each identity provider's page in the Claude parent organization.

The first is "Who can sign in with this identity provider?" Its options are "Everyone at its domains", the default, and "Only people in its SCIM directory", where the directory is the users and groups that identity provider syncs through SCIM.

The second is "Show this identity provider on the sign-in page?", where "Hidden at sign-in" removes it from every sign-in page.

You use these settings with split domains, which route one verified domain through more than one identity provider. Split domains are in beta for parent organizations enrolled in centralized management, on Enterprise plans and Claude Platform.